A deployment script reads an agent in Claude Managed Agents (beta), edits the configuration, and writes it back. If the agent has moved to another version in the meantime, the script should find out instead of overwriting blindly. Sending the expected version number, 1 or higher, with the update gives it that protection: a mismatch comes back as a 409. The technique is called optimistic concurrency, and the field that enables it is `version` in the UpdateAgent request, `POST /v1/agents/{agent_id}`.